**We've always sorted our downtime by hours lost. What would we miss, according to Claude for Manufacturing?**

You would most likely miss the chronic problem. The bad actor mode of the plugin's breakdown-diagnosis skill, which ranks a plant's assets by the harm they cause over time, warns that a single ranking hides whichever problem it does not sort by. It says the chronic one is the one that hides, "because forty six-minute stoppages disappear next to one eight-hour outage."

For that reason the mode tells Claude to rank by failure frequency as well as by total downtime minutes, every time.